A 400 error after trying to switch off async tools on a scheduled deployment in Claude Managed Agents (beta) can come from sending `null`, which the API rejects. The off state is the explicit object `{"type": "disabled"}`, and the on state is `{"type": "enabled"}`, which can be supplied at creation or in a later update. Both values go in the deployment's `async_tools` field, written `AsyncTools` in the C# and Go SDKs and `asyncTools` in the Java and PHP SDKs.

```json
{ "async_tools": { "type": "disabled" } }
```